Extending Claude's abilities through the Claude API can mean using something Anthropic already built or uploading something of your own. In both cases the unit is an organized folder that bundles instructions with scripts and resources. A ready-made one such as `pptx` is pre-built and maintained by Anthropic, while one that a developer uploads is called custom. These folders are Agent Skills, and a Messages API request that uses them needs the code execution tool.